**How to join a Zoom meeting in Client View from the CDN**

These steps follow the web quick start in the Zoom plugin's `build-zoom-meeting-sdk-app` skill, from Anthropic's knowledge-work-plugins repository. Client View is the full-page form of the Zoom Meeting SDK on the web.

1. Gather what the skill lists as prerequisites: a Zoom app with Meeting SDK credentials, an SDK Key and Secret from Marketplace, and a development environment for the platform. Web is one option; the others are Android, iOS, macOS, Unreal, Electron, Linux and Windows.
2. Load version 3.1.6. Five vendor scripts come first, then the SDK.
3. Call `ZoomMtg.preLoadWasm()` and `ZoomMtg.prepareWebSDK()`.
4. Call `ZoomMtg.init()`, and place `ZoomMtg.join()` inside its `success` callback.

```html
<script src="https://source.zoom.us/3.1.6/lib/vendor/react.min.js"></script>
<script src="https://source.zoom.us/3.1.6/lib/vendor/react-dom.min.js"></script>
<script src="https://source.zoom.us/3.1.6/lib/vendor/redux.min.js"></script>
<script src="https://source.zoom.us/3.1.6/lib/vendor/redux-thunk.min.js"></script>
<script src="https://source.zoom.us/3.1.6/lib/vendor/lodash.min.js"></script>
<script src="https://source.zoom.us/3.1.6/zoom-meeting-3.1.6.min.js"></script>

<script>
ZoomMtg.preLoadWasm();
ZoomMtg.prepareWebSDK();

ZoomMtg.init({
  leaveUrl: window.location.href,
  patchJsMedia: true,
  disableCORP: !window.crossOriginIsolated,
  success: function() {
    ZoomMtg.join({
      sdkKey: 'YOUR_SDK_KEY',
      signature: 'YOUR_SIGNATURE',  // Generate server-side!
      meetingNumber: 'MEETING_NUMBER',
      userName: 'User Name',
      passWord: '',  // Note: camelCase with capital W
      success: function(res) { console.log('Joined'); },
      error: function(err) { console.error(err); }
    });
  },
  error: function(err) { console.error(err); }
});
</script>
```

In the call to `init`, `leaveUrl` is the current page's address, `patchJsMedia` is `true`, and `disableCORP` is the negation of `window.crossOriginIsolated`. The `join` call receives five values (`sdkKey`, `signature`, `meetingNumber`, `userName` and `passWord`) and two callbacks, `success` and `error`. Two comments in the code flag details to watch: the signature is to be generated on a server, and the password field is written `passWord`, with a capital W.